A medical science liaison wants a short, dependable profile of each approved drug that competes closely with her company's candidate, and she is tired of summaries that say "effective and well tolerated" without numbers.

In the asset-comps workflow from the anthropics/life-sciences GitHub repository, the synthesis phase gives each marketed competitor at Level 1 or 2 of its four competitor levels one paragraph of 3-6 sentences. The paragraph covers five things. It states the mechanism in one sentence. It gives efficacy with specific numbers and safety with incidence rates, though figures already in a table row aren't repeated. It sets out limitations: who can't use the drug and where it falls short. It ends the coverage with positioning, meaning when physicians use it. These points are written as connected prose, not split into labelled parts such as "Efficacy:" or "Safety:".